**Provisioning a bucket is a slow process at my company. Could we run Enterprise Frontier Safeguards on Anthropic's storage instead?**

That isn't possible, since Enterprise Frontier Safeguards (EFS, currently in beta) requires a bucket that you own. EFS is Zero Data Retention for eligible organizations using Claude's most capable models, which means Anthropic doesn't retain your prompts and responses. Anthropic-managed storage works differently: Anthropic stores encrypted copies of the workspace's prompts and responses. For that reason, a Claude Platform workspace on Anthropic-managed storage isn't on EFS.

You'll need the bucket in your own cloud account so that it can receive Sealed Safety Data, the encrypted prompts, responses, and model reasoning that EFS writes out.